**Insuring the costly prefix against changes further down**

In a data-analysis agent built on the Claude API, the tools and system prompt are large and constant, while `messages` keeps growing and can shift in ways that cost the tail its cache hit. The constant part should stay readable from cache regardless. Since `tools` render before `system`, one breakpoint on the final static system block covers both. The conversation is left to the platform, if the model and platform support that. The result is an explicit system-prefix `cache_control` marker paired with top-level automatic caching.